Sailors using a passage-planning assistant often follow up with "What if we leave a day later?" The developer wants Claude to build on its earlier reasoning, and his idea is to extract that reasoning word for word and paste it into the next prompt.

Claude's thinking blocks don't offer the raw reasoning, but they cover his goal another way. Thinking is the work Claude does before answering, and the Messages API returns it in blocks with two parts. The readable part is a summary or no text at all; it is never the raw thinking. The second part is the signature, an encrypted copy of the full thinking that Claude can pick up on a later turn.

To continue the voyage plan, the app adds the whole response to `messages`, thinking blocks included, and sends those blocks unchanged, even the ones with empty text.